**Q: I heard the Claude Agent SDK for Python has a Redis session store, but after pip install I can't find anything to import. Is my install broken?**

Your install is probably fine. The Redis adapter was one of three reference `SessionStore` adapters added in version 0.1.64 of the Claude Agent SDK for Python, and none of them was shipped in the wheel. `SessionStore` is the SDK's protocol for session storage. The adapters were placed under `examples/session_stores/` as copy-in files, so users had to copy the one they needed into their own project.

The three adapters stored data differently:

- **S3** wrote JSONL part files, mirroring the TypeScript S3 reference.
- **Redis** used RPUSH/LRANGE lists plus a zset index.
- **Postgres** used `asyncpg` with jsonb rows.